**Q: Why did the `find` action in the browser-use-demo keep behaving like a plain text search, with no error showing up?**

One cause was an argument that the SDK had stopped accepting. The `find` action in `browser_use_demo/tools/browser.py`, in the anthropics/claude-quickstarts repository, passed `temperature` to its `messages.create()` call. According to the demo's changelog, the `anthropic` SDK 1.0 and later no longer accepts that argument, so the call raised a `TypeError`. The error was swallowed, which meant `find` always fell back to plain text search. On 9/29/26 the `temperature` argument was removed from the call. A second swallowed error, a 404 from the retired `claude-3-5-sonnet-20241022`, was addressed on the same date.